Nine parts make up the finished client performance report, and only two of them are allotted 1-2 pages: the performance summary and the holdings detail. One page each goes to the executive summary, allocation overview with charts, market commentary, activity summary, planning notes, and disclosures and disclaimers. The cover page shows the client name, period and firm logo. This layout is set by client-report, a skill in Anthropic's anthropics/financial-services repository.